**My MCP server keeps crashing. The Discord is the official support line, right?**

No. The MCP Contributor Discord is not a support channel. It is meant for people working on the Model Context Protocol and its projects.

What you should do depends on the problem. If you have a reproducible bug, report it as an issue on the repository it affects; each MCP SDK and project repository has its own issue tracker. If you are really asking how to use MCP, start from the documentation. One exception applies to bug reports: if the problem is a vulnerability, use a security advisory and never post it in a public channel.